To remove a Bundle Domain from a Claude Tag Bundle through the Claude API, send a `DELETE` request whose path names the Bundle first and the Bundle Domain second:

```
DELETE /v1/organizations/claude_tag/bundles/{bundle_id}/domains/{domain_id}
```

Here `{bundle_id}` stands for the Bundle's identifier and `{domain_id}` stands for the identifier of the Bundle Domain being removed. This operation is in beta, and its name in the API is Delete Bundle Domain.